Getting a Workload Identity Federation rule accepted by the Claude API doesn't prove it's limited to your own workloads. The API turns away rules that are open to all of an issuer's customers only on certain shared issuers, such as GitLab.com and GitHub Actions, so don't count on it elsewhere. Whenever many customers share an issuer, write your organization, project, or repository on that platform into every rule, or their tokens would match too. For GitHub Actions, the claim to use is `repository_id`.